Can a platform use a workspace again while it handles bucket setup for a customer on Anthropic's Enterprise Frontier Safeguards (EFS)? It can when the workspace is a linked one. Among the bucket tasks of an organization that offers EFS to other companies, this one is known as reusing a linked workspace, and its companions are finding buckets and reviewing the setup files.